Before a job interview in Tokyo, a graduate student tries to work out why the company he is applying to seems to be both a policy research house and a technology provider, and how it divides its business.

The explanation lies in how Nomura Research Institute (NRI) was formed. According to Anthropic's case study on the firm, NRI came from a merger of two companies. One was Nomura Research Institute, Japan's first private think tank, established in 1965. The other was Nomura Computer Systems, which introduced Japan's first commercial computers. The case study says NRI provides services and solutions across four business segments: Consulting, Financial IT Solutions, Industrial IT Solutions and IT Platform Services. NRI also uses Claude in Amazon Bedrock to automate complex Japanese document analysis for its clients.